A paralegal liked to watch each step scroll past while Claude organized documents in Cowork. After an update the app looked different, and the running commentary seemed to have vanished, leaving a single row in its place.

The steps are still there. In third-party (3P) deployments, Claude Desktop v4.16336.0 (2026-11-03) updated the app to the new Claude look, with new colors, icons and type. As part of that update, Claude's steps and progress notes in Cowork and Chat were placed behind one status row.

Clicking the status row opens it and shows the steps and notes. Anyone who maintains internal guides with screenshots of Cowork or Chat will find that pictures taken before v4.16336.0 show the older colors, icons and step layout.